**Q: Some of our developers use Claude Code on the web as well as locally. I figured the usage report would merge all of that into one row per person. Does it?**

It does not merge them. The Claude Code Usage Report, from the Claude API's beta endpoint `GET /v1/organizations/usage_report/claude_code`, reports remote and local usage as separate rows. The `is_remote` boolean on each record tells you which kind you are looking at: it says whether the usage came from remote Claude Code sessions, such as Claude Code on the web.

```json
"is_remote": false
```

A value of `true` marks a row of remote usage, and `false` marks a row of local usage. For a combined daily total per developer, add up that person's remote and local rows yourself.